**The Claude Code `Stop` hook and structured output**

The `Stop` hook, which Claude Code runs when the main agent has finished responding, also runs when Claude returns structured output that matches your JSON schema. Its control over the turn is weaker in that case. A Stop hook ordinarily keeps Claude working by blocking or by returning `additionalContext`, but after schema-matching structured output the turn can end even if the hook does either one.